Refresh errors in signing in with Claude, a Beta Service, each have their own remedy:

* `invalid_scope`: the refresh requested a scope that the person didn't approve. Omit `scope`, or list approved scopes only.
* `invalid_grant`: the refresh token has expired or is no longer valid. Have the person sign in again.
* `invalid_client`: either the client assertion failed or **Offline access** is off on the app's **Permissions** tab. Check both, and turn the setting back on if needed.